# Onboarding dialogue: a new engineer meets Linked billing

**New engineer:** Some of our Claude API calls carry a beta header and others don't. Is that an oversight?

**Lead:** No. We use Linked billing, a Claude Platform OAuth feature that's in beta on the Claude API. Customers pay for the Claude usage in our product through their own Claude organization. We registered an OAuth app, each customer links to it once, and we choose who pays on every request. The beta header is `user-profiles-billing-2026-10-01`, and it's needed only when a request sends `billing_policy`.

**New engineer:** What happens when a request has no `billing_policy`?

**Lead:** We pay. The same is true when `bill_to` is `self`. The customer pays when `billing_policy` sets `bill_to` to `user_profile`.

**New engineer:** I assumed the `anthropic-user-profile-id` header did that.

**Lead:** That header names the user profile, our record for the customer. It goes on each request that our operator service account sends for a linked customer. That's the non-human account in our organization that can bill linked customers. The body still decides the payer.

**New engineer:** My ticket moves a feature from `claude-sonnet-4-6` to `claude-sonnet-5-6`. Does Linked billing support both?

**Lead:** Yes, along with `claude-sonnet-5-5` and `claude-sonnet-5`. The supported Opus models are `claude-opus-5-6`, `claude-opus-5-5`, `claude-opus-5`, `claude-opus-4-8`, `claude-opus-4-7`, `claude-opus-4-6`, and `claude-opus-4-5-20251101`. For Haiku, there are `claude-haiku-5-5` and `claude-haiku-4-5-20251001`.

**New engineer:** And Fable and Mythos?

**Lead:** `claude-fable-5-2`, `claude-fable-5-1`, and `claude-fable-5`, plus `claude-mythos-5-2`, `claude-mythos-5-1`, `claude-mythos-5`, and `claude-mythos-preview`. That makes twenty supported models.